**Q: I picked a federation rule while creating my MCP tunnel, and now the deploy needs its ID. I've been all over the tunnel's detail page in the Claude Console and can't find it. Where is it hiding?**

It isn't on that page, because the federation rule is an organization-level object and is not stored on the tunnel. Look on the **Rules** tab of the Workload identity page (`platform.claude.com/keys/workload-identity?tab=rules`) for an ID of the form `fdrl_...`.

Deploying an MCP tunnel on Claude Platform (research preview) with programmatic access, the mode based on Workload Identity Federation, also requires your organization ID. That is a UUID shown on the Organization page (`platform.claude.com/settings/organization`). Both come on top of the tunnel ID (`tnl_...`) and tunnel domain, which are on the tunnel detail page.